Phase 3 of the asset-comps skill, in Anthropic's GitHub repository anthropics/life-sciences, is called Synthesis and is described in `references/03-synthesis.md`. It runs under this condition:

```
current_phase == "synthesis"
```

Its job is to turn research findings into a well-organized competitive map for the subject asset, meaning the drug being assessed. The map begins with what the landscape means for that asset and sets the main rivals against it. Everything after the opening is a reference document, dense with facts and written to be read through.